Mei runs the back end for a bike rental app. After her server executes a function that Claude asked for, she has been pasting the bare output into the chat as an ordinary sentence, with nothing tying it to the request or saying whether the call worked.

Tool use with Claude on Amazon Bedrock has a structure for this, the tool result part, named `toolResult`. Each one includes three things:

- The tool use ID, matching the ID on Claude's original request.
- The actual output from running the tool.
- A status indicating success or error.

In the example from Claude Academy's Amazon Bedrock course, a date and time tool returns the output "2025-04-03 12:54:00" with the status "success". Mei builds a `toolResult` like that for each request, copies the ID from the request that it answers, and sends the parts to Claude in a user message.